# Reference card: inspecting a CMEK key from the cloud side

When Anthropic can't use a customer-managed encryption key (CMEK), the cloud provider's own tools show how the key is configured. This card covers three of them.

## AWS KMS: print the key policy

```bash
aws kms get-key-policy \
  --region <REGION> \
  --key-id <KEY_ARN> \
  --policy-name default
```

The output is the key policy. On Claude Platform on AWS, set it beside the policy shown on the setup page. A difference between them points to a key policy mismatch, which makes attaching the key fail.

## Google Cloud KMS: check the grant

```bash
gcloud kms keys get-iam-policy <your-key-name> \
  --project=<your-project-id> \
  --location=<region> \
  --keyring=<your-keyring-name>
```

Run this to check the grant to Anthropic's service account. One thing that blocks that grant is domain restricted sharing, a Google Cloud organization policy, and the fix is to add an exception. Two further causes of failed verification on Google Cloud KMS need their own look: the key's organization label must carry your Anthropic organization ID in lowercase, and the key's primary version must be enabled, since a disabled or destroyed version fails.

## Claude Platform on AWS: read the denied event in CloudTrail

If attaching a key keeps failing after you have checked the policy, the key and your permissions, open CloudTrail in the account that holds the key and locate the denied `kms:` event. The event names the calling principal. For cryptographic calls it also includes the encryption context. Correct what the event reveals, then click **Save** once more.